**The three components of MSApps Mac Agent Hygiene compared**

MSApps Mac Agent Hygiene, listed among the plugins in the Claude marketplace, keeps a Mac running Claude Code agents from running out of disk space by pairing a daily LaunchAgent (a scheduled macOS background job) with an MCP server. Its listing shows three included components, and their names are similar enough to be worth separating.

| Component | What it is | What the listing says about it |
|---|---|---|
| Mac Agent Hygiene | A component that runs locally | "Runs on your computer" |
| mac-agent-hygiene | A skill | Should be used when the user asks for things such as "clean up the Mac" or "remove old worktrees" |
| /hygiene-status | A slash command | Gives a disk hygiene snapshot for the Mac |

The skill and the command are reached in different ways. The mac-agent-hygiene skill matches ordinary requests. Some describe a symptom ("the disk is full", "why is my Mac full"), some state a goal ("free disk space"), one names a topic ("stale worktrees"), and one asks for setup ("install the hygiene agent").

The /hygiene-status command is invoked by name. Its snapshot reports how much space is free, along with caches, stale worktrees and LaunchAgent state.